Resumable Messages, when turned on in a Claude API request, change how a refusal of that request is handled. The plain manual retry, a loop in your own code that resends a declined request (`stop_reason: "refusal"`) to each model in order, is not the approach for such a request. A separate procedure, refusals and fallback with Resumable Messages, applies in its place.